A small test object that appears briefly under `verify/` or `safeguards-data/verify/` in a customer-held Enterprise Frontier Safeguards (EFS) S3 bucket comes from "Test setup" or a later check. Anthropic's verifier writes, reads and deletes such objects and their versions, and only in those two folders. It also reads the bucket configuration, and it may read inventory report manifests (`manifest.json` and `manifest.checksum`) under `inventory/` and `safeguards-data/inventory/`. The CloudFormation template gives it the role `anthropic-efs-${RoleDigest}-verify`, where RoleDigest is the stack's 20-character value.